Omar is building a web portal where support engineers hand jobs to Claude Code running on a server, with nobody at a terminal. Sometimes Claude needs to ask a clarifying question. Omar wants that question to appear in his portal and the engineer's reply to travel back to Claude.

A PreToolUse hook, which runs ahead of a tool call, fits this need. Claude asks such questions through the `AskUserQuestion` tool. Claude Code 2.1.85 (March 26, 2026) let PreToolUse hooks satisfy `AskUserQuestion`, enabling headless integrations that collect answers through their own UI.

Omar's hook shows the question in the portal and waits for the engineer's reply. It then returns two things together: `updatedInput`, which carries the collected answer, and `permissionDecision: "allow"`. Returning `updatedInput` alongside that allow decision is what satisfies the question. His server needs version 2.1.85 or later.